Zero-Touch Improvement is Delight.ai's name for a planned direction for its customer support agents, which Sendbird engineer Clara Park described as "AI improving AI." In her description, the agent learns continuously, customers can see what is going wrong and why, and fixes happen without a human in the loop. When Anthropic interviewed her, customers still had to come to Delight.ai to diagnose a problem and deploy a fix, and the team wanted customers to own that themselves.